A wealth adviser with a Windows laptop and an S&P Global login wants company research skills inside Claude, and he would like the exact clicks.

Using the S&P Global Plugin in Claude Cowork, which is a tab in the Claude Desktop app, requires a paid Claude plan (Pro, Max, Team or Enterprise) and Claude Desktop for macOS or Windows. The plugin's README gives these steps:

1. Open Claude Desktop and navigate to the **Cowork** tab.
2. Click **Customize with Plugins**.
3. In Browse Plugins, select **Personal**.
4. Click the plus sign "+" to add the plugin.
5. Authenticate with S&P Global credentials when prompted.

The plugin works with S&P Global data, so he also needs access to that data through a subscription.